**How to list and delete rollup rules with the tres-rollup-rules skill**

The TRES Finance plugin for Claude Code includes a skill named tres-rollup-rules. A rollup rule consolidates repetitive sub-transactions into one aggregated entry per day or month. To remove rules, the skill has Claude follow these steps, running GraphQL through the TRES Finance MCP connector.

**1. List the rules.**

```graphql
query ListRollupRules($limit: Int, $offset: Int, $status_In: [String]) {
  subTransactionRollupRule(limit: $limit, offset: $offset, status_In: $status_In) {
    totalCount
    results { id name interval startDate endDate nextActivationDate status rule }
  }
}
```

The first call uses the variables `{"limit": 50, "offset": 0}`, and Claude paginates if `totalCount` is above 50. Status filters are written in title case, for example `status_In: ["Active"]`.

**2. Show them.** Claude presents a numbered markdown table with Name, ID, Status, Interval, Date range (or "indefinite") and the key filters: wallet, asset, direction, fees and any optional filter.

**3. Check the status.** The API deletes only rules whose status is PENDING. An active rule has to go through TRES support.

**4. Confirm, then delete.** Once the user has confirmed the rule IDs, Claude runs:

```graphql
mutation DeleteRollupRules($ruleIds: [Int]!) {
  deleteSubTransactionRollupRules(ruleIds: $ruleIds) {
    results { deletedIds failures { ruleId reason } }
  }
}
```

**5. Report both outcomes.** Claude tells the user which IDs appear in `deletedIds` and gives the reason for each entry in `failures`. The typical reason is that the rule is already active.